The person who holds the Owner role for a retailer's Claude organization has been asked to keep Claude from reading certain labeled Microsoft 365 files. She needs to know where to start and what access the job takes.

She is looking for sensitivity label blocking, a public beta rolling out on Claude Enterprise plans, announced on November 18, 2026. An Owner turns it on in claude.ai under Organization settings > Data and privacy > Blocked sensitivity labels. There are two steps: connect a Microsoft tenant, then add the Microsoft Purview sensitivity labels to block. The person connecting needs one of the Microsoft admin roles listed in the Help Center article, so she should check that list first. Once labels are added, Claude won't read the content of files and email that carry them, on a best-effort basis.